**When creating a Claude API service account may need an interactive credential**

A user OAuth token or a Console session is what the Claude API means by an interactive credential. One of these may be necessary when the service account being created, a named workload identity that federation rules target, is to hold the `admin` role instead of the default `developer` role. An `org:admin` token from a workload identity federation rule may therefore not be enough for that case. The condition concerns requests to the beta endpoint `POST /v1/organizations/service_accounts` that send `"organization_role": "admin"`.